Running on Claude Platform on AWS or another cloud platform means talking to your account team before you rely on one user profile (an API record identifying an application's requests) for your entire application. On Claude Platform itself, that arrangement is open to you with no customer-by-customer eligibility check, provided your offering is non-promptable (no open-ended prompts with open-ended output for end users) and you hold the key and bucket. No other path in Enterprise Frontier Safeguards (EFS) for customer traffic, which is in beta, skips the check.